Can the agent fetch an image-resizing utility on the fly? A developer at a sticker-printing shop asks this while testing on the company's Kubernetes cluster, where every package install attempt fails.

It can't, by design. Claude Managed Agents (beta) offers the `cma-sandboxes` Helm chart, which runs one sandbox pod per session on your own cluster. The chart runs the sandbox image as a non-root user with a read-only root filesystem, so an agent cannot install packages during a session. The published image is Alpine Linux with `bash`, `curl`, `jq`, and the `ant` CLI.

Tools beyond those must be in the image ahead of time. Build both of the chart's images from the repository at the release's tag, push them to your registry as `cma-dispatcher` and `cma-sandbox` tagged with the chart's version, and point `image.registry` at that registry.